"How much of this sale do I actually keep?" asks Kenji, a ceramicist who has just sold a glazed teapot on Etsy and is looking at a payout smaller than the price on the listing.

His question matches `calculate-etsy-fees`, one of the skills in the Product Pricing for Etsy plugin from the Claude marketplace. The skill is meant for moments when a seller asks what Etsy takes or how much they keep. It calculates all Etsy fees and the profit for an order by country, and it covers five kinds of fee: listing, transaction, payment processing, regulatory and Offsite Ads.

Since the calculation is done by country, Kenji's country matters alongside the details of the teapot order. With the plugin added to Claude, he asks about that order, and the skill works out the fees and the profit that remains.